**Q: I included the Zoom Video SDK headers in my Windows project, yet the compiler says `error C2065: 'YUVRawDataI420': undeclared identifier`. My guess is that the class is defined in a separate header I haven't pulled in. Is that it?**

Yes, that matches the diagnosis in the Zoom plugin's Build Errors Guide, published in Anthropic's knowledge-work-plugins repository. In the Zoom Video SDK for Windows, `YUVRawDataI420` is only forward-declared in some headers, meaning that they name the class without defining it. The fix is to include the raw data definition header:

```cpp
#include "zoom_sdk_raw_data_def.h"
```

In the guide's required include order, this header is the last of the SDK headers, after `zoom_video_sdk_api.h`, `zoom_video_sdk_interface.h` and `zoom_video_sdk_delegate_interface.h`.